**Can the API summarize a threaded conversation whenever I ask?**

Not on demand. With message threads, the Claude beta that stores a conversation server-side so each request carries only new messages, compaction on demand is unavailable. What you can get is a summary that the API writes when the conversation hits a token threshold, provided you run on the Claude API, Claude Platform on AWS, or Claude in Microsoft Foundry. You request it with the `compact_20260112` edit, and only one form of that edit is valid on a thread.